**Q: Can someone walk me through what a minimal Python listing of Claude org rate limits does, line by line? I don't see a key passed anywhere.**

```python
client = anthropic.Anthropic()

rate_limits = client.organization.rate_limits.list()

for entry in rate_limits:
    models = f" ({', '.join(entry.models)})" if entry.models else ""
    print(f"{entry.group.type}{models}")
    for limit in entry.limits:
        print(f"  {limit.type}: {limit.value}")
```

No key appears because the default client from `anthropic.Anthropic()` reads the Admin API key from the `ANTHROPIC_API_KEY` environment variable, as the CLI also does. The `list()` call queries the Rate Limits API, and iterating the result fetches more pages automatically. The `models` line builds a label of model names, or an empty string when a group has none. The code then prints `entry.group.type` with that label, followed by `limit.type` and `limit.value` for every item in `entry.limits`.